**I assumed that with Linked billing in Claude Platform OAuth, everything happens between my server and Anthropic, and my customers never look at anything from it. Is that right?**

No, part of it is visible to them. Customers of an app that uses Linked billing see an approval page. Since they will encounter that page, it belongs in your picture of their experience. They also see spend caps and emails.

One caution applies to all of this: Claude Platform OAuth is a Beta Service. That means it is prerelease software, its endpoints, parameters, and behavior can change while the beta runs, and it might not be suitable for production use.